**What does the model get told when it summarizes?**

A product manager reviewing a long-running support agent asks her team what guides the summary that replaces old conversation. The agent uses compaction in the Claude API (the `compact_20260112` edit) with no custom `instructions`, so the default prompt applies. It reads:

> You have written a partial transcript for the initial task above. Please write a summary of the transcript. The purpose of this summary is to provide continuity so you can continue to make progress towards solving the task in a future context, where the raw history above may not be accessible and will be replaced with this summary. Write down anything that would be helpful, including the state, next steps, learnings etc. You must wrap your summary in a `<summary></summary>` block.

If the team later sets `instructions`, their text replaces this prompt entirely.